**I remember the Zoom plugin's full Video SDK web example starting the camera first and adding event listeners at the very end. Is that the sequence?**

No, the listeners come before the camera. In the complete Zoom Video SDK for Web example from the video-sdk skill of the partner-built Zoom plugin, in Anthropic's knowledge-work-plugins repository, the code joins, gets the media stream and sets up event listeners. Only then does it start the user's own video and audio, render that video, and finally render existing participants.

```javascript
await client.join(topic, signature, userName);
stream = client.getMediaStream();
setupEventListeners();
await stream.startVideo();
await stream.startAudio();
// attach own video here
await renderExistingParticipants();
```

`setupEventListeners()` and `renderExistingParticipants()` are the example's own helper functions. A separate `leaveSession()` function exits with `await client.leave()`.